More than 700 actions for contacts, conversations, calendars, deals and workflows is the figure given for MakeBox's tools for GoHighLevel in one Claude marketplace listing. The claim there is that the full set of those tools comes along, even though the plugin is presented for hair, nail, lash and barber salons. The listing in question belongs to Beauty Salon CRM by MakeBox.